**Four misconceptions about Claude Haiku 5.5, corrected**

**"The cheapest model must have the smallest limits."** Claude Haiku 5.5 starts from $0.10 input and $0.50 output per million tokens (MTok). That undercuts Claude Sonnet 5.6 at $2 / $10, Claude Opus 5.6 at $4 / $20, and Claude Fable 5.2 at $8 / $40. Its limits are nonetheless identical to theirs, with a 1M token context window and 128K max output on all four.

**"It is only a classifier."** Classification is one target among several. Since its release on October 7, 2026, Claude Haiku 5.5 has been positioned for high-volume, latency-sensitive work, which also covers extraction, routing, and subagent tasks.

**"Prompt caching has a single price."** There are six for Claude Haiku 5.5, because writing to the cache for 5 minutes, writing for 1 hour, and reading from it are each priced in two tiers. When a prompt has up to 100,000 tokens, a cache read is $0.01 / MTok, a 5-minute write is $0.125 / MTok, and a 1-hour write is $0.20 / MTok. Once the prompt exceeds 100,000 tokens, the read is $0.05, the 5-minute write $0.625, and the 1-hour write $1 per MTok.

**"The Batch API discount covers input only."** For Claude Haiku 5.5, the 50% discount applies in both directions. A workload billed $3 for input and $5 for output at standard rates costs $1.50 plus $2.50 when submitted through the Batch API.